`@anthropic-ai/sdk` and `anthropic-ai/sdk` look almost identical but are different Anthropic packages for the Claude API. The name with the leading `@` is the TypeScript SDK on npm, which supports Node.js, Deno, Bun, and the browser. The name without it is the PHP SDK on Packagist, which uses value objects and the builder pattern. Both packages are at latest version `1.25.0`.